An engineer at a nonprofit selects **Submit for review** in the developer portal for Anthropic's directory and is refused with **Already submitted by another organization**. She worries that a stranger has claimed the nonprofit's volunteer-scheduling plugin. Then a colleague recalls sending the same repository folder through the old Claude Console form.

That earlier submission can explain the message. Until a Console submission is withdrawn or moved, the portal at claude.ai/directory/manage can refuse a submission for the same repository and folder with exactly those words. The fix begins at **Plugin submissions** in the Claude Console. If the entry has a **Withdraw** button, she selects it and submits again in the portal. If it has none, she deletes any portal draft for that repository and folder, then emails `directory@anthropic.com` to have it moved.